**Four load-bearing fields in the supplier-caused flag**

The claude-for-manufacturing plugin, in Anthropic's `anthropics/claude-plugins-official` repository, defines a handoff contract called the supplier-caused flag. The skill `root-cause-capa` emits it when a quality investigation examines whether a vendor caused a defect, and the skill `supplier-quote-request` consumes it to begin looking for an alternate source. The contract singles out four fields as carrying real weight.

`evidence_against` must be present even when the list is empty. `root-cause-capa` does not return one unqualified verdict. It ranks candidate causal chains and attaches both supporting and contradicting evidence to them. Passing along only the supporting half would turn a ranked hypothesis into a confident claim, which the contract describes as "how a supplier gets accused on half the picture."

`competing_candidates` is required on the same grounds. A cause that narrowly led among three near-equal candidates is a different claim from one that was clearly ahead, and the buyer opening a sourcing action deserves to know which of the two applies.

`part_revision` is nullable elsewhere but required for sourcing. `supplier-quote-request` hard stops when the revision in the document library disagrees with the one in the ERP item master, because sending a supplier the wrong revision is the classic, expensive error the skill exists to prevent. With no revision, that check cannot clear, so the flag blocks instead of degrading to a reduced response.

`approval_state` governs the entire payload. A flag in `draft` is a finding for review and nothing more. A sourcing action starts only from an `approved` flag, and the consumer must never take the existence of a flag as a sign that someone approved it.